**Q: I'm building a little lookup table of our service accounts in Terraform, and I keep going back and forth on which field means what. How do `id`, `name` and `description` differ?**

In the Anthropic Terraform provider's `anthropic_service_accounts` data source, the three attributes on each entry of `items` serve different purposes. The `id` is the tagged ID of the service account. The `name` is a slug identifier chosen by an admin. The `description` is free text, and it is optional. All three are read-only Strings. This example maps each account's name to its ID:

```hcl
data "anthropic_service_accounts" "all" {}

output "ids_by_name" {
  value = { for sa in data.anthropic_service_accounts.all.items : sa.name => sa.id }
}
```